The Gong access key and access key secret used by the Claude Tag Gong connector are generated by a Gong technical admin. Gong ties the key to the admin who created it. For that reason, a dedicated admin account should generate the pair where possible. Gong's own guide to creating the credential is at help.gong.io/docs/receive-access-to-the-api.